**Does Claude Fable 5.2 spawn subagents constantly? A colleague says yes, but I hardly ever see one.**

You can both be right, because the amount of delegation depends on your harness and your tasks. A subagent is another agent that the model starts through a tool to handle part of the work. In Anthropic's testing, Claude Fable 5.2 rarely started one on short tasks with a minimal subagent tool. In an agentic coding product whose prompts invite delegation, it delegated readily.

Effort, the setting for how much the model thinks and works, is another difference to check. At higher levels such as `xhigh` and `max`, Claude Fable 5.2 used subagents in an agentic coding product to review its own work. Claude Fable 5.1 didn't do that on the same tasks.